A flower-delivery company adds seasonal growers to its planning channel as Slack guests. A home-made script turns Claude off when one joins and back on when the last one leaves, and it often misses a departure.

Claude Tag's guest policy does this job with one setting. It applies to everyone in the channel, staff included, while a Slack guest is in it. With the Claude Tag API (beta, Claude Enterprise organizations only), send Update Slack Channel this `settings` object:

```json
{"settings": {"guest_policy": {"type": "restrict"}}}
```

Claude then doesn't answer while a guest is present. In claude.ai the option is labelled **Restrict**. Its opposite, `{"type": "allow"}` or **Full access**, lets Claude answer.

Shared channels are an exception: through Slack Connect or across an Enterprise Grid, the guest restrictions can apply even with no guest. Changing the policy on a channel can also end its running sessions.